**This role reads the audit log, and I never granted that**

*Odd one. A role on Claude Platform on AWS called `GET /v1/compliance/activities` successfully, yet `ListComplianceActivities` appears nowhere in the statements I wrote. How?*

Look at the managed policies attached to the role. Any managed policy with the `List*` wildcard includes `ListComplianceActivities`, because the action name begins with `List`. That action authorizes reading the Activity Feed of the Compliance API, the organization-wide audit log that includes access transparency events.

A principal with such a policy is therefore authorized for the feed without the action being spelled out. The action is account-scoped, and the route works only after the Compliance API is set up for the organization.